Pure similarity scores capture context and intent less well than an LLM can, so letting a model like Claude reorder search results gives more accurate retrieval. The gain has a price in two places. Every search carries the cost of an LLM API call, and results arrive later because the pipeline waits for that extra call to finish. Claude Academy's Vertex AI course lists this mix of better accuracy, higher latency and added cost as the trade-offs of re-ranking.